**Questions from a maintainer adding events to an existing MCP server**

The answers describe SEP-3415, the Events Extension for the Model Context Protocol (created 2026-10-05, Final). A Final SEP is a historical record, so check the current specification for later changes.

**Will adding the extension alter messages my server already sends?**
No existing message changes. The extension contributes new methods under `events/`, new notifications under `notifications/events/`, five new error codes, and a single new optional field on the `subscriptions/listen` filter.

**Do events replace `notifications/resources/updated` or the `list_changed` notifications?**
They do not, and both remain unchanged. Events are a separate primitive for domain-specific occurrences, such as a production incident being created, that have no specific resource to map to.

**My server already lets clients watch resources. Can I expose that through events?**
A server MAY implement resource watching through events. The event mechanism and the resource notification mechanism are still independent of one another.

**What happens with peers that lack the extension?**
A client that does not implement it never sends `events/*` requests. A server that does not offer it responds to them with `-32601` (Method not found).

**If I offer only poll and push, which threats in the SEP's threat model still apply?**
Payload and authorization threats apply in every delivery mode: prompt injection through payloads, exposure of sensitive data in event infrastructure, unauthorized subscription or delivery after revoked access, and treating an event as authority to act. The remaining threats are specific to webhook mode, because only that mode makes outbound requests to client-supplied URLs. None of the three modes is mandatory.